Priya runs engineering at a game studio with twelve programmers. They are about to start using Claude Code through the studio's Claude Console (API) organization, and she has no idea how much throughput to ask for so that people don't queue behind each other.

Claude Code has per-user rate limit recommendations for this, expressed in tokens per minute (TPM) and requests per minute (RPM):

| Team size | TPM per user | RPM per user |
| - | - | - |
| 1-5 users | 200k-300k | 5-7 |
| 5-20 users | 100k-150k | 2.5-3.5 |
| 20-50 users | 50k-75k | 1.25-1.75 |

Her twelve programmers fall in the middle row, so she plans on 100k-150k TPM and 2.5-3.5 RPM each, which comes to 1.2 million to 1.8 million TPM in total. The limits apply to the organization as a whole, not to each person. Should the studio grow to thirty people, she would use 50k-75k TPM per user.